**Where a Clinical Trial Forecast report puts its weight**

Clinical Trial Forecast is a skill in Anthropic's anthropics/life-sciences repository. It estimates the probability that a registered clinical trial meets its goal and returns that probability with a cited report and the simulation model behind it. Its style guide, `prompts/STYLE_GUIDE.md`, sets out a principle under the heading "Attention proportional to load": Claude is to give space and prominence to whatever is load-bearing for the forecast's uncertainty, and not to the mechanics of the model.

In practice, one piece of reasoning sits at the middle of the report. The guide calls the derivation of the forecast trial's effect from the earlier data the "centre of gravity" of the Summary, the narrative and the appendix. That derivation is made of the following steps, each included where it applies:

1. The observed phase 2 delta and its sampling error.
2. The selection correction, also called the winner's-curse correction.
3. The retention or attenuation of the effect from phase 2 to phase 3, with its calibration on precedent pairs.
4. The penalties for design changes.
5. The translation to a second co-primary endpoint.
6. The reference arm, for a head-to-head comparison.

The evidence, the alternatives that were considered and the sensitivity of the estimate to each step are all to be set out in full.

To check the balance, the guide offers a test based on the tornado, the sensitivity analysis that shows how far each parameter swings the estimate. The number of words given to a parameter should be roughly proportional to its swing there. A parameter with less than about 2 percentage points of swing appears as a table row and does not get a section.